**I put our help center link in the system prompt and added the domain to `allowed_domains`. Shouldn't that be enough for my Managed Agents agent to fetch it?**

No. In Claude Managed Agents (beta), `web_fetch` only opens URLs that reached the session through an accepted source, and neither of those places is one. A URL doesn't count if it appears only in the system prompt, the agent's configuration (`allowed_domains` entries included), Claude's own output, output from `bash` or the other sandbox tools, an MCP tool result, or a file attached to a user message. The `allowed_domains` list restricts where the tool may go, but it doesn't introduce URLs. Send the help center URL in the text of a user message instead.